A 3840x2160 px screen capture attached as an ordinary `image` block is scaled down by Claude, to 2576x1449 px on Claude Opus 5.6. The identical capture returned as a tool's output can produce a validation error, since it exceeds that model's 2,576 px long edge. Resizing in application code beforehand prevents the failure, as long as the result also fits the model's visual-token limit. This no-downscaling rule covers screenshots and zoom images sent in `tool_result` content to the computer use and browser use toolsets.